Live artifacts (interactive pages) made in chats can still be deleted by `chatSessionRetentionDays` after an administrator of Claude Desktop on 3P (third-party mode) has stopped them from opening, because looking at a saved preview is not treated as use. The key that stops them from opening is `liveArtifactsEnabled`. Switching it off removes none of the pages itself, but a page that cannot open also cannot use connectors or ask Claude.